**Declining pushed files on a Hardware Buddy device**

Some maker devices have no use for files pushed from the Claude desktop app, and declining them takes nothing more than silence. When a user drops a folder on the Hardware Buddy window and the device sends nothing back to the opening command, the desktop waits a few seconds, times out and reports the failure to the user. The opening command left unacknowledged is `char_begin`, the first message of folder push in the Hardware Buddy BLE protocol.